**Two extra headers on one `ant` command**

Sending more than one header of your own from the `ant` CLI to the Claude API takes a line break between the headers. Write each as `Name: value` on its own line in the environment variable `ANTHROPIC_CUSTOM_HEADERS`, and run the latest version of `ant`:

```bash
ANTHROPIC_CUSTOM_HEADERS="X-Team: docs
X-Environment: staging" ant models list
```

Here the assignment precedes the command and is not exported. Be careful with `export`: Claude Code, SDK-based programs and anything else in the same terminal that reads the variable would then send the headers too. The variable has no effect on Claude Models on Google Cloud (Anthropic managed).